Six agents at an IT help desk share one stored credential for the ticketing tools, so the gateway can't tell the triage agent from the one that closes tickets. The team wants every call to prove which agent made it.

Agent identity in self-hosted Claude Managed Agents fits this need. Once the issuer is set up, the server can sign a short-lived JWT naming the agent. To send it, add an `auth` field to the agent's MCP server entry:

```yaml
mcp_servers:
  - type: url
    name: tickets
    url: https://mcp-gateway.example.com/tickets
    auth:
      type: agent_token
      audience: https://mcp-gateway.example.com
```

The server signs a fresh token for each tool listing and each tool call. It travels as `Authorization: Bearer <token>`, taking the place of a vault credential, so the shared credential is not sent. Configure the gateway to accept an agent's tokens before that agent begins sending them, or its calls can fail.